**A 400 when creating a Managed Agents environment with packages and a host allowlist**

A 400 on environment creation in Claude Managed Agents can come from listing `packages` while restricting the network and leaving package managers disallowed. The flag that permits them is false unless set, as is the flag for MCP servers. The fix is `"allow_package_managers":true`, as in this networking block:

```json
{"type":"limited","allowed_hosts":["api.example.com","*.example.com"],"allow_mcp_servers":true,"allow_package_managers":true}
```

Allowed hosts are given as bare hostnames such as `api.example.com`, with no scheme in front. This host-restricted setting is the `limited` networking type.